**Bash timeouts in Claude Code**

The Bash timeout in Claude Code marks the point at which an unfinished command is handled one of two ways. Claude Code can move the command to the background, where it continues running. That isn't possible when background commands are turned off, either through the `CLAUDE_CODE_DISABLE_BACKGROUND_TASKS` environment variable or by starting in bare mode. In those cases the command stops when the timeout arrives. To change the timeout itself, set the Bash timeout environment variables.